"Scaling Considerations" in the plugin-structure skill's advanced `enterprise-devops` example, part of Anthropic's plugin-dev plugin, gives five points for a large Claude Code plugin. Performance comes from separate MCP servers for parallel operations. Organization relies on multi-level directories for scalability. Maintainability uses shared libraries to reduce duplication. Flexibility rests on environment configs that enable customization. Security is built from layered security hooks and validation.